**Briefing for a marketer who runs several Attentive accounts**

*Subject:* the Attentive plugin in the Claude marketplace.

*What it is.* The plugin's tagline reads "Attentive, inside the AI tools you already use." Behind it is the Attentive MCP server, which joins an Attentive account to Claude and to other AI assistants.

*Multiple accounts.* Someone responsible for more than one Attentive account is able to switch among them. The choice extends to the accounts that person has access to. Because channels and features depend on each account and its enabled capabilities, what is offered may differ after a switch.

*Brand materials.* For email, the server supports creating templates and editing them. Users can apply brand kit styles and fonts and can reuse brand assets they already have.

*Automation.* Journeys are Attentive's automated programs. A journey can be started from a template or from a supported trigger, and then shaped by adding or editing its steps and branches. Its status is managed through three actions: publishing it, pausing it, or archiving it.

*Approval before changes.* AI assistants connected through the server are instructed to obtain the user's confirmation ahead of creating or changing content, scheduling sends, or changing live programs. Building a new email template is a case of creating content, so it falls under this instruction.